Does a free-text search box make a Claude-based product promptable? Not on its own. Someone can type "a quiet hotel near the old town" or "a birthday gift for a gardener" and receive only hotels from the developer's inventory or matching listings from the developer's catalog. The wording of the request is open, but the result is restricted. Claude Platform, which classifies each offering as promptable or non-promptable by what end customers can do, places typical travel search and retail shopping assistants in the non-promptable class for the reason called limited output.